**`inferenceBedrockAwsCliPath`**

`inferenceBedrockAwsCliPath` gives Claude Desktop on 3P (Claude Desktop configured for third-party inference) the absolute path to the `aws` executable. It is a string key, labeled **AWS CLI path**, and has been available since version 1.13576.0. Leaving it unset means the executable is found on PATH. With the Bedrock Mantle provider the key is ignored; Mantle authenticates with a bearer token and needs no AWS CLI on the device.